**Q: My primary Claude model takes the `speed` and effort level I send, but a backup model might not. What should I do ahead of time?**

A: Set those values on the fallback entry for that model. The client-side refusal fallback middleware (beta) in the Claude SDKs leaves such settings as they are when it retries a refusal, so an effort level or `speed` that the fallback model doesn't support produces that model's 400 error. An entry can replace a value or remove it with `null`:

```json
{"model": "claude-sonnet-5-5", "speed": null}
```

Streaming requests in TypeScript, C#, Java and Ruby apply only an entry's `model` and `speed`, so an effort override has no effect on them. Python, Go and PHP apply all entry fields when streaming.